**How many projects one request returns**

At most 20 projects come back when a client lists projects through Anthropic's Compliance API without choosing a size. That ceiling can be lowered as far as 1 or raised as far as 100, and it is an upper bound on the results in a response. The setting that controls it is the optional `limit` query parameter of `GET /v1/compliance/apps/projects`, the List projects endpoint.